`Fence` in `commerce_common/fencing.py` is part of how the `anthropics/commerce-agents` reference treats third-party text: it is sanitized, fenced and capped instead of being read as-is, under rules 1–4 of the commerce-trust-safety skill in the commerce-builder plugin. A second module, `commerce_common/memory.py`, deals with facts the agent remembers. Rather than being remembered without a filter, those facts are schema-validated and go through one write filter, which rules 12–15 of the same skill cover.